An inventory tool has Claude update stock counts in a supplier's web portal. Its Python developer needs one function that runs a turn's browser calls and survives a failure midway.

With the browser use tool (`browser_toolset_20260801`) and the Claude API Python SDK, the function answers every browser block in order and stops executing after the first exception:

```python
NOT_EXECUTED = "Not executed: an earlier action in this turn failed."

def process_tool_calls(response):
    tool_results = []
    failed = False
    for block in response.content:
        if block.type != "tool_use" or block.toolset_name != "browser":
            continue
        result = {
            "type": "tool_result",
            "tool_use_id": block.id,
            "toolset_name": "browser",
        }
        if failed:
            result["content"] = NOT_EXECUTED
            result["is_error"] = True
        else:
            try:
                result["content"] = handle_browser_action(block.name, block.input)
            except Exception as err:
                result["content"] = f"Error: {err}"
                result["is_error"] = True
                failed = True
        tool_results.append(result)
    return tool_results
```

`handle_browser_action` is the application's own dispatcher to its browser automation. This version assumes that only the browser toolset is declared; other tools would be routed at the `continue`. The returned list goes into a new `user` message.